A developer who contributes to Anthropic's Terraform provider has reworked several resource schemas. Before merging, she wants to know whether people with existing infrastructure code would be worse off after upgrading.

The GitHub repository anthropics/terraform-provider-anthropic has a tool for this question, `tfcompat`, in `tools/tfcompat`. It takes two checkouts of the provider:

```
tfcompat OLD NEW
```

It reports every configuration or state that a provider built from checkout NEW treats worse than one built from checkout OLD. To do so, it hosts both providers offline and has Terraform validate and plan the same generated workspaces under each. Because both builds receive identical workspaces, she can compare their outcomes directly. She passes the branch her change targets as OLD and her own working copy as NEW. The `breaking-changes` CI job runs this same check on every pull request.